**Safety data follows the original link**

The bucket and key that receive a workspace's safety data under Enterprise Frontier Safeguards (EFS) are those of the customer it was first linked to, whoever is sending traffic through it now. Put a new customer on an existing workspace and user profile, and their safety data is delivered to the earlier customer's bucket and key. Editing the workspace is no fix, because Claude Platform offers no way to change or remove its customer. Each customer-linked workspace, together with its user profile, serves a single customer.